**We run several sites with totally different egress filtering. Is there one firewall recipe for a Claude Enterprise MCP tunnel?**

There isn't a single recipe; the rules follow how each network filters traffic. Match each site to one of four cases:

- **Hostname filtering:** allow the hostnames that your deployment uses.
- **Wildcard filtering:** `*.relay.anthropic.com` can stand in for the two tunnel client hostnames, `elm.relay.anthropic.com` and `maple.relay.anthropic.com`.
- **IP address filtering:** for the connections to Anthropic, allow outbound TCP 443 to the ranges that Anthropic's IP addresses page lists as inbound.
- **Forward proxy:** set one up for the tunnel. Only the stack's connections to Anthropic go through it.

In the IP case, note the wording: your rule is outbound, but the ranges to copy are the ones labeled inbound.